Developers from two companies compare notes in a chat thread. One builds a sales-coaching tool and the other a lab-inventory assistant, and both get a 403 when they try to record a customer as qualifying.

Both companies offer Enterprise Frontier Safeguards (EFS) on Claude Platform, and the failing request is the one that marks a customer as eligible. What the 403 means depends on each setup.

The sales-coaching tool's customers apply to Anthropic directly. In that arrangement the platform doesn't mark customers and doesn't get the eligibility list, so the 403 is expected and needs no fix. The same goes for the 404 it sees on the request for the newest list version.

The lab-inventory assistant's customers don't apply directly. For that company, the fix for a 403 on a mark is to ask its Anthropic account team.